**Q: Our staging server is plain HTTP. That should be fine for Zoom Cobrowse as long as it isn't production, right?**

Not unless it is a loopback or local development host. The zoom-cobrowse-sdk skill, from the partner-built Zoom plugin in `anthropics/knowledge-work-plugins`, says the Zoom Cobrowse SDK requires HTTPS and that HTTP works only on loopback/local development hosts. It lists two more network requirements. Cross-origin requests to `*.zoom.us` must be allowed, and your CSP (Content Security Policy) headers must allow Zoom domains. The skill points to its CORS and CSP troubleshooting guide for configuring those headers. A shared staging server that isn't local therefore needs HTTPS along with both of those settings.